**Worked example: deleting a profile on Google Cloud**

A team runs Claude through Google Cloud (Anthropic managed). One of its end customers has closed their account, and the team wants to remove the matching user profile, `uprof_011CZkZCu8hGbp5mYRQgUmz9`. The Delete User Profile endpoint of the Claude API, found in the beta section of the API reference, handles this.

An engineer begins by confirming that the application has stopped sending this profile's ID, because that step belongs ahead of the delete. She then stores the ID in a variable and sends the request to `claude.googleapis.com`, with `ANTHROPIC_GOOGLE_CLOUD_PROJECT` already set to the team's project:

```bash
USER_PROFILE_ID=uprof_011CZkZCu8hGbp5mYRQgUmz9

curl https://claude.googleapis.com/v1/projects/$ANTHROPIC_GOOGLE_CLOUD_PROJECT/locations/global/claudeOrganization/invoke/v1/user_profiles/$USER_PROFILE_ID \
    -X DELETE \
    -H 'anthropic-version: 2026-10-21' \
    -H "Authorization: Bearer $(gcloud auth application-default print-access-token)"
```

Two details set this command apart from a call to `api.anthropic.com`. The path `/v1/user_profiles/...` sits behind the prefix `/v1/projects/.../locations/global/claudeOrganization/invoke`, and the bearer token comes from `gcloud auth application-default print-access-token` in place of an Anthropic API key.

The endpoint answers with status 200 and a `BetaDeletedUserProfile` object:

```json
{
  "id": "uprof_011CZkZCu8hGbp5mYRQgUmz9",
  "type": "user_profile_deleted",
  "user_profile_id": "uprof_011CZkZCu8hGbp5mYRQgUmz9"
}
```

She checks that `type` reads `user_profile_deleted` and sees the deleted profile's ID in both `id` and `user_profile_id`. To learn what happens after the delete, she turns to the User profiles guide.